**Declaring the display size for computer use**

The pixel dimensions of the display are mandatory when defining the `computer_20241022` version of the computer use tool in the Claude API beta Messages endpoint (POST `/v1/messages`). Width goes in `display_width_px` and height in `display_height_px`; both have a minimum of 1, so 0 is out of range. Two fixed strings complete the required set, `name: "computer"` and `type: "computer_20241022"`. A display 1280 pixels wide and 800 high is written like this:

```json
{"type": "computer_20241022", "name": "computer", "display_width_px": 1280, "display_height_px": 800}
```